A photo-printing service has a GitHub Actions workflow that reaches the Claude API on pushes to main, yet fails with `Authentication failed` when it runs for a pull request. The workflow uses Workload Identity Federation (WIF), where a federation rule checks the claims in GitHub's identity token. The most common GitHub Actions-side cause of a failed exchange is a `sub` claim format that doesn't match the rule, because the trailing segment depends on the trigger:

```text
repo:<owner>/<repo>:ref:refs/heads/<branch>
repo:<owner>/<repo>:pull_request
repo:<owner>/<repo>:environment:<name>
```

These forms cover branch pushes, pull-request runs and environment-gated deployments. A rule whose `subject_prefix` is `repo:your-org/your-repo:ref:refs/heads/main` does not match a `sub` ending in `pull_request`. The team can confirm this on the Claude Console authentication history page, where the attempt's entry then shows the reason `match_subject_prefix`.